**My batch has been running for a while now and some of it is already done. Did I miss my window to cancel? I figured you could only call it off before it started.**

You haven't missed it. In the Claude API, a Message Batch can be canceled at any point until its processing ends, including after work has begun. The cutoff is the end of processing, not the start.

To cancel, POST to `/v1/messages/batches/{message_batch_id}/cancel` with your batch's ID in the path. The batch then moves into a `canceling` state. While it is there, the system may finish in-progress requests that cannot be interrupted before the cancellation becomes final.